**What unit does an MCP client cache when a list arrives in pages?**

A client that fetches a long list in several requests might wonder whether to store one combined entry or one entry per response. The Model Context Protocol (MCP), in its 2026-07-28 specification, settles on the individual page: each one can be cached on its own. Developers familiar with HTTP will recognize the approach, since `Cache-Control` treats paginated resources the same way. The rule covers list operations such as `tools/list` or `prompts/list` whenever their results are paginated.